The 00b judge-setup prompt of the Claude Code Migration Kit, which builds the harness that compares original and ported code, has two prerequisites. One is a signed-off feasibility verdict. The other is the test census from call #3 of the feasibility report, which records which tests hit the public surface and which import internals. Two placeholders are filled in before use: `[target language]` and `[reviewer model]`. The second value comes from the Model plan signed off at the feasibility gate.